**Macs turn unmanaged while Linux machines report an error**

An administrator of a mixed fleet sees two symptoms after a Claude Desktop update. The Macs act as if no policy exists, and the Linux machines show a configuration error. All of them hold only the keys `isDxtEnabled`, `isDxtSignatureRequired`, and `isDxtDirectoryEnabled`.

Claude Desktop v2.37337.1 (2026-10-13) removed those former names, and the effect depended on where the policy lived:

- A macOS profile or Windows user policy holding only former names was no longer read as managed configuration, so the device became unmanaged.
- A Windows machine policy or Linux managed settings file holding only former names was reported as a configuration error, and local settings stayed disabled.

One repair serves every platform. Set `isDesktopExtensionEnabled`, `isDesktopExtensionSignatureRequired`, and `isDesktopExtensionDirectoryEnabled` to the values that the old keys had.